A construction-scheduling agent on Claude Fable 5.2 swaps in a revised system prompt once a project moves from planning to build. The request, which also returns earlier thinking blocks, fails with a 400 error. The developer's workaround is to hold the swap until the history has been compacted.

That delay will not help. On Claude models that run the prefix check, a request that edits the system prompt or `tools` mid-conversation can be rejected with a 400, even at a natural break. In Anthropic's test on Claude Opus 5.5 and Claude Fable 5.2, such edits sent with earlier thinking blocks got the error even as the first request after a compaction at a token threshold.

The change belongs in `messages`, where the platform supports it, with the system prompt and `tools` left as they were. New instructions go in a mid-conversation system message. A new tool goes through add, remove, or turn off tools (beta).